**Q: Experienced editor here. What does the Eddie AI plugin expose for building, changing and exporting an edit?**

The Eddie AI plugin's listing in the Claude marketplace includes these tools for edits and sequences:

- `create_edit_result`
- `create_video_sequence`
- `append_to_edit`
- `analyze_edit`
- `delete_edit`
- `crop_segments`
- `animate_segments`

For export, it lists `export_edit` and `export_selects`. Going by the names, two tools create something new, three act on an existing edit, and two act on segments. On the output side, the listing says that you can export the timeline to Premiere, DaVinci Resolve or Final Cut Pro, or render an MP4.